**Automatic caching has no effect on an identically marked last block**

Automatic caching, the top-level `cache_control` field on a Claude API request, is a no-op when the last block already holds an explicit marker with the same TTL (cache lifetime). Both forms default to 5 minutes, so the pair below matches and the top-level field changes nothing:

```json
// Top-level field
"cache_control": {"type": "ephemeral"}
// Last content block of the last user turn
messages[-1].content[-1].cache_control = {"type": "ephemeral"}
```

Giving only one of them `ttl: "1h"` makes the TTLs differ, and the request then fails with a 400.